# How to fetch a Claude API service account with curl

These steps read one service account, a named non-human identity in your organization, through the Claude API's beta Get Service Account endpoint.

**1. Get the right credential.** You need an OAuth access token that carries the `org:admin` scope. An Admin API key will not be accepted. The token can come from a workload identity federation rule, or from this login command:

```bash
ant auth login --scope org:admin
```

**2. Set the account ID.** IDs for service accounts begin with `svac_`. The ID fills the string path parameter `service_account_id` at the end of the URL.

```bash
SERVICE_ACCOUNT_ID=svac_01SDCCSbTxrXDpWc1phhtcfK
```

**3. Send the request.**

```bash
curl https://api.anthropic.com/v1/organizations/service_accounts/$SERVICE_ACCOUNT_ID \
    -H 'anthropic-version: 2026-10-21' \
    -H "Authorization: Bearer $ANTHROPIC_API_KEY"
```

The variable is called `ANTHROPIC_API_KEY`, but for this endpoint its value has to be the `org:admin` OAuth access token from step 1.

**4. Read the JSON.** The sample 200 response holds eleven fields. Five of them describe the account in general: `id`, `type`, `name`, `description` and `organization_role`. The other six come in pairs of a timestamp and an actor ID:

- `created_at` and `created_by_actor_id`
- `updated_at` and `updated_by_actor_id`
- `archived_at` and `archived_by_actor_id`

Compare the returned `id` with the one that you sent, and check `name` to confirm that it is the account you meant to look up.